Azure's logging services for Claude in Microsoft Foundry are set up inside the customer's own Azure subscription. Turning them on does not widen who can see the customer's content: neither Microsoft nor Anthropic gains access beyond what is necessary for billing and for operating the service. The logging configuration is part of the subscription that the customer uses for Foundry.